**Pylon in the Claude Marketplace**

Pylon is a customer support platform, and the Claude Marketplace on claude.com carries a listing for an integration that connects it to Claude. The listing, at claude.com/marketplace/plugins/pylon, sums up the integration in one line, "Search and manage Pylon support issues," and offers an "Add to Claude" button.

The longer description says that the integration lets a person access Pylon's platform directly from Claude in order to search, manage, and resolve customer issues. According to the listing, it also helps users stay on top of their support queue while connecting Claude's insights to real customer conversations.

The integration supplies ten tools, which are the named operations it makes available to Claude. In the alphabetical order of the listing, they are:

1. `create_issue`
2. `get_account`
3. `get_contact`
4. `get_issue`
5. `get_issue_messages`
6. `get_user`
7. `search_accounts`
8. `search_issues`
9. `update_account`
10. `update_issue`

Each name begins with a verb and continues with the kind of Pylon record involved. Four verbs appear across the set. One tool name starts with `create`, five start with `get`, two start with `search`, and two start with `update`. The records named are issues, issue messages, accounts, contacts and users.